# How to archive a Claude Managed Agents memory store on Amazon Bedrock with curl

A memory store holds agent memories for Claude Managed Agents. These steps archive one through the beta API on Amazon Bedrock. The action is irreversible, so confirm the store before step 3.

**1. Set the variables.** The command reads five of them: `AWS_REGION`, `AWS_ACCESS_KEY_ID`, `AWS_SECRET_ACCESS_KEY`, `AWS_SESSION_TOKEN` and `MEMORY_STORE_ID`.

**2. Know where the request goes.** The host is regional, `https://bedrock.$AWS_REGION.amazonaws.com`, and the route is `POST /anthropic/v1/memory_stores/{memory_store_id}/archive`.

**3. Send the request.** It has no body.

```bash
curl https://bedrock.$AWS_REGION.amazonaws.com/anthropic/v1/memory_stores/$MEMORY_STORE_ID/archive \
    -X POST \
    -H 'anthropic-version: 2026-10-21' \
    -H 'anthropic-beta: managed-agents-2026-04-01' \
    --aws-sigv4 "aws:amz:$AWS_REGION:bedrock" \
    --user "$AWS_ACCESS_KEY_ID:$AWS_SECRET_ACCESS_KEY" \
    -H "x-amz-security-token: $AWS_SESSION_TOKEN"
```

**What the authentication lines do.** AWS credentials authenticate the call through SigV4, the AWS request-signing scheme. The `--aws-sigv4` option tells curl to sign the request for the `bedrock` service in the chosen region, and `--user` supplies the access key ID and secret access key. The session token travels separately in the `x-amz-security-token` header.

**What the Anthropic headers do.** The endpoint accepts `anthropic-version`, a string, and `anthropic-beta`, an array of AnthropicBeta values. Both are optional. The command above sets the version to `2026-10-21` and the beta value to `managed-agents-2026-04-01`.